**Q: In Anthropic's Founder's Playbook, what comes after the Idea stage, and does the way I use AI change?**

The MVP stage comes next, and both the founder's question and AI's role change. During the Idea stage the guiding question is "Is this worth building?" In the MVP stage it becomes "What exactly should we build first?" The guide says AI's primary role shifts at that point from research partner to construction crew. It also describes reaching the end of the Idea stage as the moment when a founder is no longer betting on a hunch and is executing against evidence.